Gating, in Anthropic's small-business plugin, is the check on which connected tools a skill needs, and the connector-neutrality rule says it works "by category, never by vendor." A skill that requires accounting data asks for "a ledger (MYOB, NetSuite, QuickBooks, Xero, or Zoho Books)," and having any one of the five connected opens the gate. The connector map used by the plugin's router, which picks the skill for an owner's request, is written in the same way.